The Checkout.com MCP, available through the Checkout.com plugin in the Claude marketplace, supports the investigation of payment operations. Under the heading "INVESTIGATE PAYMENT OPERATIONS", its listing says users can query payment data and statuses and review their payment operations. The listing also notes that lookups in a user's Production account are read-only.